If a Claude Code subagent runs on a different model than the default you exported, check two places that take priority. One is the agent's definition: any `model` field there wins, and `inherit` counts. The other is the spawn itself, where Claude may pass a model for that agent. Either one beats the environment variable `CLAUDE_CODE_SUBAGENT_MODEL` from v2.1.251 onward. Versions earlier than v2.1.251 worked the other way, letting the variable override both of them.